A board-game publisher's build bot needs Claude to run shell commands, and its developer drafts a JSON schema with an extra field for a comment on each command. The draft has no place in the bash tool on the Claude API.

The bash tool is schema-less: the developer provides no `input_schema`, the field that would otherwise describe a tool's inputs. Its schema is built into Claude's model and can't be modified. The inputs that Claude sets are `command`, the bash command to run, and `restart`, set to `true` to restart the session. The Python definition therefore has only two keys:

```python
tools=[{"type": "bash_20250124", "name": "bash"}]
```

The developer deletes the drafted schema, gives up the comment field, and writes the handler to read `command` and `restart` from the input of each `tool_use` block that Claude returns.